Priya runs a small translation agency with three computers: a Mac, a Windows laptop, and a Linux workstation. She wants Claude as a proper application on each of them, and one of her freelancers is on the Free plan and wonders whether he can join in.

Claude Desktop is the app for this. It brings Claude's capabilities directly to a computer, and it is available on macOS, Windows, and Linux, where it is in beta. What each person can do depends on the plan. Chat works on every plan: Free, Pro, Max, Ultra, Team, and Enterprise. The freelancer can therefore install Claude Desktop, sign in, and chat. He can't use Claude Cowork, the feature for handing off complex, multi-step tasks without a terminal, because Cowork requires a paid plan: Pro, Max, Ultra, Team, or Enterprise.